**Connecting users who have the gcloud CLI and their own Google accounts**

When people in an organization have their own Google accounts and the gcloud CLI on their devices, Claude Desktop on 3P can reach Claude Models on Google Cloud (Anthropic managed) with credentials saved locally. That service is Anthropic's Claude API billed through Google Cloud, and it requires Claude Desktop 19.9903.0 or later. Every device needs the CLI installed, and every user completes a browser sign-in that saves Application Default Credentials on the machine. The sign-in expires, and renewing it means repeating the same step. This method is called gcloud sign-in, and its command is:

```bash
gcloud auth application-default login
```